Asking an Owner to resubmit the same attestation and comment will not get around a rejection that the comment caused in claude.ai's **Security Center**. Upgrading the member's role does not help either. The Security posture page can decline an attestation on account of its comment, and role plays no part in that outcome. Such rejections are known as refused saves, and they apply to Owners as well.